**Q: I already write ECL for value sets at work. My understanding is that Claude's SNOMED CT Terminology connector accepts it. Correct?**

Correct. The SNOMED CT Terminology connector, which SNOMED International builds and maintains for Claude, can expand value sets using Expression Constraint Language (ECL). Expanding a value set means producing the SNOMED CT concepts that belong to it. This sits alongside the connector's other uses, such as looking up concepts by code or name and checking that a code exists and is active. Like every operation in the connector, expansion is read-only.